**Q: So even with Microsoft 365 connected, customer-inquiry-intake won't email our customers itself, correct?**

Correct. The customer-inquiry-intake skill in the Claude for Manufacturing plugin sends nothing to the customer. It drafts the open questions about an RFQ as sendable text, and the estimator is the one who sends them. That send is the first approval gate in what the skill calls Chain 1, a point where a person has to act. Microsoft 365 is read-only by default, and no mail is sent on anyone's behalf. The same restraint applies to the plant's ERP system: the skill writes nothing back to it.